**`get_preprint` in Claude's bioRxiv connector**

`get_preprint` is the tool of Claude's bioRxiv connector that retrieves comprehensive metadata for a specific preprint. It returns the full abstract, contact information for the corresponding author, funding details, license information and the PDF URL. The result also states whether the preprint has been published in a peer-reviewed journal.